**Frequently asked questions about configuring the Claude API advisor tool (beta)**

*Which model writes most of the output?*
The executor does. The advisor tool is a server-side tool that involves two models: an executor, which handles most of the token generation, and an advisor, which is consulted for planning.

*What is the smallest definition that works?*
Three fields are enough: a type, a name and the advisor model.

```json
{"type": "advisor_20260301", "name": "advisor", "model": "claude-opus-5-6"}
```

The fields `max_uses`, `max_tokens` and `caching` can be added, but each one is optional.

*Can I restrict the number of consultations?*
Yes. Set `max_uses`, which counts consultations per request. Once the cap is exceeded, the `content` of the `advisor_tool_result` block is an error object instead of advice:

```json
{"type": "advisor_tool_result_error", "error_code": "max_uses_exceeded"}
```

*Is the advisor's prompt cached if I do nothing?*
No. Leaving out `caching` means the advisor's prompt is not cached.

*How do I turn caching on?*
Add a `caching` field to the tool definition. It controls the advisor's own prompt and takes the shape of a cache breakpoint:

```json
"caching": {"type": "ephemeral", "ttl": "5m"}
```

The `ttl` (time to live) accepts `"5m"` or `"1h"`, and `"5m"` applies by default.

*What happens on each call once caching is on?*
Every advisor call writes a cache entry with the TTL you configured. Advisor calls that come later in the conversation then read the stable prefix from the cache.